For an escape-room design tool, a developer wrote a function that guesses how hard each puzzle request is and assigns a token allowance for reasoning. The guesses are often wrong, and he wants to stop maintaining the function now that the tool runs on Claude Opus 4.7.

His function mirrors extended thinking, the manual `budget_tokens` mode of earlier models. Claude Opus 4.7 uses adaptive thinking, in which the model decides how much to think. The developer steers that decision with the effort parameter, whose default on the Claude API is `high` for Claude Opus 4.7. He can drop the guessing and choose an effort level.

If he changes models later, the thinking labels differ. Claude Opus 4.7 and Claude Haiku 5.5 are listed as "Adaptive". Claude Fable 5.2, Claude Opus 5.6 and Claude Sonnet 5.6 are listed as "Adaptive (always on)".